**Got `thread_continue_in_flight` in a trace, but my code never saw an exception. Did the Claude SDK hide something?**

The SDK's helper for message threads (beta, header `message-threads-2026-08-12`) recovered for you. A continue request sends only the new messages and relies on the conversation that the API stored. When such a request fails with one of three codes, the helper replays, meaning it sends the full conversation once in a new create request:

- `thread_not_found`
- `thread_already_continued`
- `thread_continue_in_flight`

Your trace should show that create request right after the error. The automatic replay covers those three codes. `thread_fingerprint_mismatch` and `thread_unsupported_request` are different: by default they reach your code.